**Is there a parameter or second endpoint that gives me the original PowerPoint someone attached to a claude.ai chat?**

Not when claude.ai stored it as extracted text. Some documents attached to chats, for example Word files, PowerPoint files and some PDFs, are kept as the text claude.ai extracted from them. For those, the Compliance API's Download file content endpoint returns that text under the original file name, and the original document isn't available through the Compliance API. Images have a similar caveat: you can receive a processed copy in place of the uploaded bytes. What Claude Enterprise organizations get from this endpoint is the content claude.ai stored, which doesn't always equal the upload.